Priya coordinates shipments for a furniture importer and wants the team's AI assistant in Slack to summarize a long thread about a delayed container. She mentions `@Claude` and gets this reply instead:

> Claude Tag has been turned off for your Claude organization (the one this Slack workspace is connected to). A Claude admin for that organization can turn it back on in Claude admin settings.

The reply comes from Claude Tag, which lets people mention Claude in Slack. It has two possible causes: the **Enable Claude Tag in Slack** switch is off in admin settings, or the organization isn't enabled for Claude Tag. Priya should ask an Owner of that Claude organization to check the switch at `claude.ai/admin-settings/claude-tag`. If the right organization has the switch on and the reply persists, the account team has to confirm that Claude Tag is enabled for it.